**How do I unit test Rust code that calls Claude without hitting the real API?**

Use the mock client that the beta Anthropic Rust SDK ships behind its `test-util` Cargo feature (`cargo add anthropic --features test-util`). The type is `anthropic::transport::mock::MockHttpClient`. You queue canned responses on it, get a client from `api.client()`, and afterwards inspect the requests it recorded.

```rust
let api = MockHttpClient::new();
api.push_message(Message::mock("Hi!"));

let question = MessageParam::user("Hello, Claude");
let params = MessageCreateParams::builder()
    .model(Model::ClaudeOpus5_6)
    .max_tokens(1024)
    .messages([question])
    .build();
let message = api.client().messages().create(params).await?;

assert_eq!(message.text(), "Hi!");
assert_eq!(api.last_request().json()["max_tokens"], 1024);
```

The first assertion confirms that the queued reply came back. The second reads the recorded request as JSON to verify what your code sent.